The read-only restriction on early tool launch comes from timing. An agent loop that streams from the Claude API can start a tool as soon as that call's `content_block_stop` event arrives, but at that point the stop reason of the response is still unknown. Standard practice is to check the stop reason before running any tool, and early launch is a deliberate exception to that rule. For this reason it covers only independent, read-only tools, whose results are discarded when the response ends with a stop reason other than `tool_use`.